**Q: Quick check on TRES rollup rules: `balance_factor = -1` is money going out?**

Correct. In a TRES Finance rollup rule, `balance_factor = -1` means OUTFLOW and `+1` means INFLOW. The field sets the rule's direction, and the matching `subTransaction` filter is `balanceFactor`, a Float taking -1 or 1.

The tres-rollup-review skill, in the TRES Finance plugin for Claude Code, calls out this sign with a warning: "get this right or every direction check is backwards." One direction-dependent problem the skill flags is a `recipientIdentifier` on an INFLOW rule, which should be `senderIdentifier`.